**Holding a wait call (Claude async tools)**

Holding a wait call means leaving Claude's call to the `wait` tool unanswered for a time. A Messages API loop does this when `wait` is the only tool called in the response and a background call is still running. The hold ends when a running call finishes or the time limit passes. The loop then answers the wait call, and any late results, the results of background calls that have since finished, travel in the same message. The tool is declared like this in Python:

```python
{"type": "wait_20261101", "name": "wait", "max_wait_seconds": 600}
```